**Self-hosted Claude Managed Agents on Microsoft Foundry. Want a model newer than our server release. What do I change?**

Add the model to `model_id_overrides` in the server's settings, then restart your servers. That step is required when `inference.provider`, the setting that chooses where model calls go, is `foundry`. It's also required when the value is `vertex`, which sends calls to Claude Models on Google Cloud (Google managed).

These two providers differ from `anthropic` and `bedrock`, where the server usually finds a newer model in the provider's model list with no change from you. Agents still name the model by its Claude API ID, and the server translates that ID for the provider.